The `generated_files` array covers output of tool use: files the assistant created during a claude.ai conversation, for example PDFs, spreadsheets or slide decks. It is part of a chat message in the Claude Compliance API's Get chat messages response, which only Claude Enterprise organizations can request, and it can be `null`.

```json
{
  "generated_files": [
    {
      "id": "claude_gen_file_01TbR8wAcCeFhJkLnPqStUvX",
      "filename": "requirements_summary.csv",
      "mime_type": "text/csv",
      "size_bytes": 2048,
      "md5": "89968669461d95416549937168269d6b"
    }
  ]
}
```